**Decision Guide: Does a Manufacturability Finding Stop the Intake?**

Step 4 of the `customer-inquiry-intake` skill, part of Anthropic's Claude for Manufacturing plugin, tests a customer's request for quotation (RFQ) against the plant's known constraints before anything goes to the customer. The constraints are materials, processes, size envelope, demonstrated tolerance capability and certifications held. The envelope and tolerances read off the drawing count as stated requirements and keep their source. Each finding can be sorted with three questions.

**1. Does it rest on a stated fact or on a blank?** A finding that depends on a missing field cannot stop anything. It becomes a scoring input for the bid/no-bid recommendation in Step 6. In the skill's words, "A disqualifier inferred from a blank is a guess."

**2. Is it a hard disqualifier?** The skill names the wrong process entirely, a part outside the size envelope, and a certification the plant does not hold. If stated facts show one, Claude returns a no-bid recommendation with the specific reason before any questions go out, since questions about a part the plant physically cannot make serve no purpose. Only the automated sequence halts. The inquiry stays open, and the estimator can override and proceed.

**3. Is it a softer concern?** A tight but achievable tolerance, an awkward material or a date that looks difficult does not interrupt the flow. It carries forward to Step 6 as scoring input.

Every violated constraint is reported individually and never as a general fail. The skill contrasts two wordings: "0.0005 in true position is below this plant's demonstrated capability on this process" is actionable, whereas "does not meet plant capability" is not.